When a team asks whether anything stops a launch, wants a product, process or feature checked for blocking patents, or needs a first-pass claim chart (an element-by-element comparison against patent claims) on the most plausible patents ahead of patent counsel's review, the claude-for-legal repository from Anthropic offers a skill for it. That skill is fto-triage in the ip-legal plugin, which gives a first look at freedom to operate and never declares a product clear.